**We build `MessageNewParams` from config values that are sometimes empty. What goes out if `Model` or `MaxTokens` ends up unset?**

The two fields behave differently, and the Anthropic Go SDK won't stop you in either case, because it doesn't check that required body or query fields are set.

`Model` is a string enum tagged `omitzero`, so an unset value is dropped from the request entirely. `MaxTokens` is a required primitive, so an unset value is sent as `0`. The Claude API can accept that `0` and return no output. Make sure that both are filled in before the call:

```go
anthropic.MessageNewParams{
	Model:     anthropic.ModelClaudeOpus5_6,
	MaxTokens: 1024,
	Messages:  messages,
}
```

Here `messages` is your `[]anthropic.MessageParam` slice.